A data engineer named Tomasz runs a nightly job in which an agent calls a Model Context Protocol (MCP) server at 3 a.m. Nobody is awake to click a consent screen, so he pasted an API key into the job's settings.

His workaround is the pattern the MCP roadmap of 2026-11-16 describes. MCP authorization assumes a person with a browser when consent is given, yet more and more callers are agents: cloud workloads with their own identity, agents acting for an absent user, and agents spawning sub-agents that should hold narrower authority than the parent. Existing servers lean on pasted API keys and long-lived refresh tokens.

Under "Agent Identity and Enterprise-Ready Security," the roadmap seeks a standardized way for servers to handle agent identities by adopting existing standards. That is current thinking, not a firm commitment, so Tomasz has a workstream to follow rather than a feature to enable.